**New role or real departure? Reading Common Room activity**

A contact starting a new role has not necessarily left the account. If their earlier role at the company lacks a `finishedAt` value, the `EmploymentStarted` entry may reflect a side role, so Claude is told to state which case the data supports. Such entries turn up among the 15 most recent activities, retrieved for a full overview with `commonroom_list_objects` on Activity, using `organizationId` and a descending sort on `activityTime`. The guidance belongs to the `account-research` skill in the Common Room plugin.